# Five wrong assumptions about MCP tunnels on Claude Platform

An MCP tunnel links Claude Platform to MCP servers in a private network by way of a tunnel stack, software that you deploy in that network. These assumptions lead to bad plans.

**"The feature is open to everyone."** MCP tunnels on Claude Platform are a research preview. To try them, submit the access request at claude.com/form/mcp-tunnels.

**"The tunnel will run our MCP servers."** A tunnel only routes traffic. Having one or more MCP servers up in your private network is a prerequisite, and operating them stays with you.

**"Any developer can set it up in the Claude Console."** The developer role can look at the **MCP tunnels** page and open a tunnel's details, with no ability to modify them. Only the organization's admin role can create or archive tunnels, rotate the tunnel token, or manage certificates.

**"Once the tunnel shows up in the list, it's live."** Creation connects nothing. Your stack has to dial in with the tunnel token, and the tunnel needs a registered CA certificate, before any connectivity exists. Planning one tunnel per small project has a ceiling too: the limit is 10 active tunnels, counted for the whole organization.

**"Programmatic access means Anthropic looks after the certificates."** With programmatic access, where the stack authenticates through Workload Identity Federation, the stack builds the CA and the server certificate inside your environment. What gets registered with Anthropic is the public certificate of the CA and nothing more, and the private key never leaves. Protecting the private keys remains your responsibility, as does replacing the server certificate before it expires.